# Questions and answers: cloud command-line tools in Claude Code's Bash sandbox

**On my Mac, `terraform` fails TLS verification when Claude Code runs it. Why?**
By default, Bash sandboxing cuts off the macOS service that verifies TLS certificates, and programs such as `gh`, `gcloud`, and `terraform` can fail as a result. Add a pattern like `gh *` for the program to `sandbox.excludedCommands`, and it runs unsandboxed with your own access to files and hosts.

**What if I use a custom TLS proxy and certificate authority?**
Look at the `sandbox.enableWeakerNetworkIsolation` setting. It carries a risk: data can leave through the certificate service.

**`vault` says I have no credentials, but I'm logged in. What fixes that?**
The sandbox hides saved credentials by default. For commands such as `vault` and `aws`, add the tool's location to `filesystem.allowRead` in your user settings. The entry lets any sandboxed command read that location. Some organizations restrict `allowRead` to managed settings, and in that case your administrator makes the change.

**Do `gcloud` and `az` get the same treatment?**
No. For these two, list the specific commands you need in `excludedCommands`, which runs them with your full access:

```json
{
  "sandbox": {
    "excludedCommands": ["gcloud projects list", "az account show"]
  }
}
```

**Could I allow writes to their configuration folders instead?**
Don't make `~/.config/gcloud` or `~/.azure` writable. A sandboxed command could leave code in either folder, and the tool would later run that code outside the sandbox.

**Where should these fixes be saved?**
If your organization requires Bash sandboxing, save them in `~/.claude/settings.json`, because Claude Code can then ignore changes in a project's `.claude` settings files.